**How does a driver actually talk to Chromium?**

*Before writing my own driver for the SDK's browser toolset, I'd love to read one end to end. Ideally something small that uses CDP.*

Open the `browser-toolset` directory of the `anthropics/claude-quickstarts` repository on GitHub: https://github.com/anthropics/claude-quickstarts/tree/main/browser-toolset. It contains a minimal driver in Python and TypeScript for the browser toolset in Anthropic's SDKs, a class that is in beta. The driver controls Chromium through the Chrome DevTools Protocol (CDP). Treat it as reading material for understanding how a driver for Claude's browser use tool fits together, because it isn't production code.